**Pull request description: onboarding path for end customers without EFS (Amazon Bedrock)**

*Why.* We serve Claude to our own customers ("end customers") through Amazon Bedrock. Our onboarding flow assumes that everyone uses Enterprise Frontier Safeguards (EFS), the feature that keeps retained prompts and responses in customer-controlled storage. Some customers don't use it, and they need a shorter path.

*Change 1: a lighter onboarding branch.* When a customer won't use EFS, the flow still creates a user profile, which identifies that customer to Anthropic, but omits the attestation. It skips project creation too, because only EFS customers are isolated in a Bedrock project. The confirmation text now says that Amazon stores and reviews this customer's requests if they are retained.

*Change 2: an account setup script.* Serving Claude Fable models or Claude Opus 5.6 to customers without EFS depends on our AWS account's retention mode, which must be set in every Region we use. The script reads our Regions from `REGIONS`, a space-separated list that we maintain:

```bash
for REGION in $REGIONS; do
  aws bedrock put-account-data-retention --mode aws_review --region "$REGION"
done
```

Each pass sets `aws_review` for the account in one Region. The command takes no project or profile, so it belongs in account setup and not in per-customer onboarding.

*Rollout order.* Run the script before enabling Claude Opus 5.6 or any Claude Fable model for customers on the new branch. Whenever a Region is added to `REGIONS`, run it again before that Region takes this traffic.

*Reviewer checks.* Confirm that the non-EFS branch submits no attestation and creates no project, and that `REGIONS` matches the Regions we actually use.